Archiving an agent works and updating that same agent returns 400 when sandbox code holds a key from the session's organization. The pattern extends to sessions, environments and deployments: reads and archives are unaffected, as are deletes of sessions and environments, while creates and updates fail. A key from a different organization fares worse, with 400 or 403 on creates and updates and 403 on other requests for these resources, even a read. Claude Managed Agents (beta) applies these errors to `limited` cloud sandboxes in stages starting December 14, 2026.